**Q: I figured fewer, broader tools were more efficient for Claude: one call returns everything and it picks what it wants. Is that wrong?**

For input cost, prefer narrow accessors over broad data dumps. Whatever a tool returns enters the context, so a dump adds tokens for records the task never uses. Compare two designs for an insurance agent on the Claude API:

```
get_all_policies()      # broad: returns everything
get_policy(claim_id)    # narrow: returns the policy for one claim
```

The second is the one to favor. When a tool really has to list things, give it `limit`, `fields` and `date_range` parameters so the model can bound the number of items, the fields returned and the time span. Verify on your eval that extra fetching turns don't cancel the savings.